`ephemeral_5m_input_tokens` is the field in a Claude API response, under `usage` and then `cache_creation`, that counts tokens written to the 5-minute prompt cache. It can show writes that the developer did not request when the request uses server tools such as web search. The explanation is that server tool results are cached automatically.